# Finishing a subagent's task after its error about a changed conversation

A task left with a Claude Code subagent can be completed by Claude directly, or handed to a newly started subagent that isn't a fork. These are the two recovery options for one particular subagent message, which contains the text `saved conversation has changed`. If you choose a replacement subagent, tell Claude explicitly that it shouldn't be a fork.